Where do prompts and outputs go when you call Claude through an Anthropic-operated service on your AWS account? Check when the workspace was created. If its creation came earlier than September 18, 2026, 00:00 UTC, processing and storage might take place outside AWS. Otherwise, Anthropic handles and keeps that content on AWS infrastructure. These are the terms for Claude Platform on AWS.